**A zero that doesn't mean the agent fetched nothing**

Usage data from a Claude Managed Agents (beta) session can't reveal how many pages the agent fetched. Fetch requests are unmetered and carry no per-request charge, so their counter in a `session.usage` event shows `0`. Searches are different: every one is priced into list cost. Within `server_tool_use`, the search counter is `web_search_requests` (C# and Go `WebSearchRequests`, Java and PHP `webSearchRequests`), and the counter that stays at zero is `web_fetch_requests` (C# and Go `WebFetchRequests`, Java and PHP `webFetchRequests`).